**A token bill inflated by instructions nobody needed**

Arjun handles the API budget at an edtech startup. Every request carries pages of formatting instructions for spreadsheets and slides, even when a teacher only asks a quick question.

Claude Skills, packages of instructions, code and resources, are cost-efficient here because of progressive disclosure, which loads a Skill in stages. Initially, Claude sees only the metadata (name and description) in the YAML frontmatter of the Skill's `SKILL.md` file. Claude loads the full contents, including helper scripts and resources, only when the Skill is relevant, so he pays only for what is used.

The October 14, 2025 Claude Cookbook estimated manual instructions at 5,000-10,000 tokens per request. A Skill costs minimal metadata until it is used, then about 5,000 tokens on full load. The saving applies to the initial context; an invoked Skill still consumes tokens.